Which object receives the tracing data from calls to Claude? A new hire on a fantasy-football newsletter's Ruby codebase can't tell from reading `Anthropic::Client.new`, and the team would prefer the wiring to be written out where the client is built.

In OpenTelemetry, that object is the tracer provider, which is configured with the span processors that handle spans. An Anthropic Ruby SDK client can be handed one explicitly through the `tracer_provider:` key of its `open_telemetry:` hash:

```ruby
client = Anthropic::Client.new(open_telemetry: {tracer_provider: OpenTelemetry.tracer_provider})
```

The value `OpenTelemetry.tracer_provider` names the provider directly in the constructor call. The key can share the hash with other settings, such as `traces: {content_mode: :content}`. Timing still counts: the tracer provider has to be registered before the first Claude API call that should be traced.